**I'm new to this and trying to work out the scope. What does the Android Video SDK skill in the Zoom plugin for Claude help with, beyond drawing the screens?**

It covers two further areas. The first is session membership: managing join and leave, and tracking participant state, by way of the events that the Zoom Video SDK emits. The second is the set of media and data paths in a session, which the skill lists as camera, microphone, share, chat, command and raw data. Raw data is marked as optional, while the other five carry no such qualifier. The Zoom plugin is partner-built and sits in Anthropic's knowledge-work-plugins repository on GitHub.